**Configured buckets and failed verification checks**

When a verification attempt fails a check in the beta Google-managed data controls API for Claude on Google Cloud's Agent Platform, that one check is described by an object of type `BetaGoogleManagedStorageFailedCheck`. A separate question is which storage bucket a region has been configured with. The Claude API represents that bucket with another object type, `BetaGoogleManagedStorageBucket`.